The sources panel in a stock-photo licensing assistant stays empty during streamed replies. Its parser opens a buffer for each new block and waits for fragments to fill it, but for web search results no fragments ever come.

Events from server tools, which the Claude API executes itself, travel in the normal server-sent events (SSE) flow, and the call and the result stream differently. A `server_tool_use` block that Claude calls directly behaves like a client `tool_use` block: a `content_block_start` event opens it, and `input_json_delta` events deliver its input. The result block, such as `web_search_tool_result`, arrives complete inside one `content_block_start` event, with no deltas after it.

The parser should read the result from that start event and accumulate deltas only for the call's input. Some individual tools have their own event names that differ, so check each tool that the assistant enables.